**An eligible customer with no mark**

Your platform found a customer eligible for Enterprise Frontier Safeguards (EFS), yet the customer has neither a mark nor a status. Creating and marking their user profile is the next move, though a profile representing your entire application must stay unmarked. Afterward, the Anthropic account team handles any marked customer whose status remains empty. Empty means `null`, `None` (Python, Rust), `nil` (Ruby) or `Optional.empty()` (Java) in `programs.efs`, which C# and Go call `Programs.Efs`.